**How do the organization-wide connector tool policy and custom role grants interact? I'm wondering if I must repeat blocks in each role, and whether a role can loosen "Needs approval."**

In Claude Enterprise, the organization-wide tool policy under Organization settings > Connectors is the ceiling. A tool blocked there is blocked for everyone regardless of role grants, so you don't need to block it again in each custom role.

A role can grant a tool that the policy sets to "Needs approval," but the stricter setting wins and members see it capped at "Needs approval." To let members set "Always allow," raise the organization-wide policy for that tool to "Always allow" first.